An on-call engineer named Lars sees two updates from his team's listed dependency bot. Claude jumped in on the one that broke the build within minutes. It ignored another whose check someone re-ran three days after the last push and which then failed.

Both outcomes follow from when PR Steward, the Claude feature that attempts to fix failing checks, starts on a listed bot's pull request. It starts by itself once a check fails or times out on the latest commit. That failure or timeout has to come within 24 hours after the pull request is opened, reopened, marked ready for review, or pushed to. The second failure fell outside that window.

This assumes the repository's **Steward** option is **On** or **On (including drafts)**. Some pull requests, such as those with auto-merge on, don't get an automatic start by default.